Early tests of a print-shop ordering assistant show calls to the quote function arriving without a paper size, which the function requires. The whole explanation in the function's definition reads "Gets a quote." The developer is tempted to patch in a default size.

On the Claude API, an invalid tool call, such as one missing required parameters, usually means there wasn't enough information for Claude (here `claude-opus-5-6`) to use the tool correctly. During development, the best approach is to write more-detailed `description` values in the tool definitions and try the request again. The new text could say when a quote is appropriate, that paper size is needed, and which sizes the shop stocks.

Two other measures exist. The app can continue the conversation with a `tool_result` marked `"is_error": true`, and strict tool use (`strict: true`) has inputs follow the schema.